**True or false: five assumptions about Managed Agents webhooks**

Each statement concerns the `data.type` values that Claude Managed Agents sends to a registered HTTPS endpoint.

**"Any edit to an agent sends `agent.updated`."** False. The event marks the publication of a new agent version, and an update that creates no version passes unreported. The rest of the family is `agent.created`, `agent.archived` and `agent.deleted`.

**"Running a deployment by hand is a good test of my `deployment_run.started` handler."** False. Manual runs emit none of the `deployment_run.*` events. Only scheduled runs send `deployment_run.started`, `deployment_run.succeeded` and `deployment_run.failed`.

**"I can pair a scheduled run's result with its start."** True. Whichever result event follows, it repeats the `data.deployment_run_id` found on that run's `.started` event, so the ID works as a join key.

**"Every `memory_store.created` corresponds to a call from my code."** False. A store cloned from one of yours by an Anthropic-operated process triggers it too, so an unfamiliar store ID is not necessarily an error. On the archival side, `memory_store.archived` appears when a store is archived, and archiving the same store again adds no second event.

**"`session.budget_reached` keeps firing while a session stays paused at its budget."** False. It announces that the session reached its budget and paused, and it is emitted no more than once per budget value. A retried delivery can still reach the endpoint twice, so deduplicate on the top-level event `id`.

One event type needs no trick question. `vault_credential.refresh_failed` is specific to MCP OAuth credentials held in a vault, and it tells you that such a credential failed to refresh.